**Where to learn Claude Code, the Claude API, and agents**

A developer who wants to study Claude Code, make calls to the Claude API, and work with agents can find all three subjects grouped in one place. Claude Academy, at academy.claude.com, gathers them into a single collection. Its name is Build with Claude, and its address is academy.claude.com/collections/build-with-claude. The API part begins at the very first call.